Which credential does a script send when it requests usage or cost figures for a Claude Console organization? The answer follows from the organization type. For Console organizations, the Usage and Cost Analytics API (beta) takes credentials of the Admin API. In practice, the script presents a Console Admin API key, or it presents a different Admin API credential such as an access token carrying the `org:admin` scope.